**Q: We run Claude Desktop against a third-party provider. Someone told me the auto-compact window for Sonnet 5.5 was cut in half in the Claude tab. Is that accurate, and can I change it?**

It's accurate. The Claude Code 2.1.352 release changed auto-compact in Claude Desktop's Claude tab, on third-party providers, to a 500K window on Sonnet 5.5 and Haiku 5.5. The window was 1M before. The change is stated for that tab, those providers and those two models.

It can be adjusted: admins can set `autoCompactWindow` to change the window. If you aren't an admin for your Claude Desktop deployment, ask one to set `autoCompactWindow`.